Suppose you belong to two Claude organizations, connected GitHub in the first, and now submit a plugin to Anthropic's directory from the second. The developer portal at claude.ai/directory/manage won't use the first organization's connection, so you have to connect your account again in the second. The account that counts for the portal's push-access check is always the GitHub account connected to claude.ai in the submitting organization.